Why might a page edited moments ago still come back with its old text through Claude Platform's web fetch tool? The tool stores results in an automatically managed cache, which speeds things up and avoids repeat requests, and how that cache behaves may shift over time. For rapidly changing sources, or when a user explicitly asks for fresh content, switch the cache off and accept slower fetches. The parameter is `use_cache`, which defaults to `true` and requires tool version `web_fetch_20260309` or later:

```json
{ "type": "web_fetch_20260318", "name": "web_fetch", "use_cache": false }
```